For a Claude Enterprise organization, the state of several compliance arrangements with Anthropic can be read in one call. US-only inference, customer-managed encryption keys (CMEK), zero data retention for Claude Code, and the HIPAA configuration for Claude Code and Cowork are all reported by the Compliance API's effective organization settings endpoint, `GET /v1/compliance/organizations/{organization_id}/settings`. The unified HIPAA configuration is there too, under the name `hipaa_full_configuration_enabled`. These values hold for the organization level and do not reflect an individual workspace's retention setting.